A mistyped database address sank the first install attempt for a brewery's batch-logging agent on Kubernetes. The developer has corrected the typo and is ready to press the up arrow and rerun the command.

For self-hosted Claude Managed Agents, a failed first `helm install` has to be cleared: he runs `helm uninstall` for that release, here `cma-server`, before trying again. Then, from the release archive's top directory:

```bash
helm install cma-server kubernetes/server/chart --namespace cma-server -f cma-server-values.yaml --wait
kubectl -n cma-server logs job/cma-server-environment-default
```

The first command installs the server chart with his values file. It creates the environment `default` and stores that environment's key in the Secret `cma-environment`. That Secret is in the namespace `cma`, although the server runs in `cma-server`. The second command shows him the result, a single line that starts `filled Secret cma/cma-environment`.